How much editing does a copied Claude Platform documentation example need before it works with a Developer API key? For a key scoped to one workspace, an SDK sample, a CLI sample or a cURL sample with an `x-api-key` header needs no edits. A key scoped to the organization adds one change, since every Claude API sample must then name a workspace in `anthropic-workspace-id`. In both cases the first step is to put the key in the `ANTHROPIC_API_KEY` environment variable, where those samples read it.